A product manager for a mobile game has been asked why engagement feels different this month. Her studio tracks player activity in Braze, and she wants Claude's help finding out what is tracked and how the numbers have moved.

Events are one of the 16 tool categories in the Braze connector for Claude, which is meant for answering questions, analyzing trends, and providing insights. Its listing in the Claude marketplace shows three event tools and two others that bear on her question:

```
get_events
get_events_list
get_events_data_series
get_custom_attributes
get_dau_data_series
```

`get_events` and `get_events_list` are separate tools despite their similar names. For movement over time, the two names ending in `_data_series` are the relevant ones: `get_events_data_series` for events and `get_dau_data_series` for DAU. `get_custom_attributes` covers custom attributes.